Midway through a long task, a logistics startup's agent began giving different answers. Priya, the backend developer, suspected that someone had changed one of the items attached to the running session, but her application logs showed nothing.

The Claude Compliance API activity feed records this kind of change. She lists activities with `GET /v1/compliance/activities` and filters on the type `platform_agent_session_resource_updated`, which means that a resource attached to an agent session was updated:

```
GET /v1/compliance/activities?activity_types[]=platform_agent_session_resource_updated
```

Each matching activity has two identifiers. `resource_id` names the resource that was updated, in the form "resource_01HX...", and `session_id` names the agent session that the resource belongs to, in the form "session_01HX...". Priya matches `session_id` against her misbehaving session and then reads the `actor` field to learn who made the update.